**Q: Still have `trustBootstrapLocalExec` in our Claude Desktop config. What replaced it, and who gets prompted if I leave it as is?**

Use `trustBootstrapDelivery`. Claude Desktop v2.37337.1 (2026-10-13) made `trustBootstrapLocalExec` an unrecognized key, so the setting no longer applied and no deprecation notice appeared.

Until the new key was set, the outcome depended on how `bootstrapUrl`, the address for bootstrap remote configuration, had been set:

- A `bootstrapUrl` set by device management was trusted without asking each user. On Windows, this held for machine policy only.
- Any other `bootstrapUrl` asked each user.

A Windows deployment that set the URL outside machine policy therefore fell in the second group and prompted its users.